"File not found," reads the tab that popped up when a developer tried to watch her bike-route planning agent in a browser. She had run `ant beta:sessions connect --web` against a Claude Managed Agents session.

The latest `ant` version opens the viewer through a file in the system's temporary directory, which redirects to the viewer URL. A browser that can't access that directory shows "File not found" or `ERR_FILE_NOT_FOUND`. That failure doesn't use up the one-time URL. On the machine running the CLI, she works through these steps in order:

1. Paste the printed URL into a browser's address bar within 2 minutes of printing. Without a browser on that machine, go to step 3.
2. If that fails or time has run out, press Ctrl+C, rerun with `--no-browser`, and paste the new URL.
3. If the new URL fails too, press Ctrl+C and rerun without `--web` for the terminal view.